How much help a user gets while testing a new Claude Code plugin is left to that user. Once the plugin is prepared, Claude is instructed to offer a choice between guided testing and testing alone. The component-by-component walkthrough, with specific test cases, happens only for a user who asks for guidance. This choice belongs to Phase 7 (Testing & Verification) of the `/plugin-dev:create-plugin` command in Anthropic's plugin-dev plugin.